**Decision guide: content spec or feature spec in Rampify**

Rampify, a Claude marketplace plugin for SEO (search engine optimization) and AI search visibility, produces two kinds of spec. The choice depends on whether the task is to plan a page or to change the site's implementation.

**File a content spec when deciding what a page should say.** A content spec lists what the page must cover. Rampify's listing places it at the end of a planning sequence: research keyword volumes for the market, group the keywords by the page that should rank, and weigh each need against what Google and its AI Overview already show. The listing's tools include `create_content_spec`, along with `derive_keyword_clusters`, `create_keyword_cluster` and `delete_keyword_cluster`.

**File a feature spec when a finding needs implementing.** Feature specs are written so that an AI coding tool can carry them out, and commits can be linked back to them. Making the change falls to the user or their coding tool. Rampify checks it on its next scan. The listed tool is `create_feature_spec`.

**Other tools with "spec" in their create or delete names** come in pairs: `create_spec_task` with `delete_spec_task`, and `create_spec_criterion` with `delete_spec_criterion`.

**Further tools in the listing** include `crawl_site`; the generators `generate_meta`, `generate_description` and `generate_schema`; `create_project`, `create_campaign` and `create_tracked_link`; and the pair `create_product` and `delete_product`.